Mei is studying statistics in the evenings after work. When she gets finished solutions to her practice problems, she nods along and then cannot solve the next one alone. Her fix has been to cover the screen with her hand and reveal one line at a time.

Claude offers a better route. A user can ask Claude to guide their reasoning process rather than provide answers, which helps develop critical thinking skills. Mei can open with a request such as "Don't give me the solution; guide my reasoning so that I work it out myself." Claude can also adapt to a person's learning style and pace, so she can say that she prefers concrete examples and wants to go slowly on probability. This applies to learning a new skill, exploring unfamiliar domains or working through complex challenges.